**What Stop does to followed pull requests**

**Stop** in a Cowork project thread doesn't end the following of pull requests. It makes news of them wait until the user or the project's chat writes in that thread again. **Stop** in the project's chat has the same effect on each thread that began with a message of the user's. Deleting a message in a thread also holds the news, but then until the user personally writes there. Followed pull requests stay followed until the user asks Claude to stop. This applies with the organization's own model provider, the project coordinator, and the GitHub connector.